**The `effort` frontmatter field for skills and subagents**

`effort` is a frontmatter field in a Claude Code skill or subagent markdown file. While that skill or subagent runs, its level replaces whichever effort level you launched with, saved, or picked.

```markdown
---
effort: high
---
```

Two things still win over it. If the `CLAUDE_CODE_EFFORT_LEVEL` environment variable is set, that level applies instead. A `maxEffortLevel` setting or an organization effort cap also limits how high the skill or subagent can run.